A two-person game studio has a launch coming, and its developer, Tomás, wants help both with putting new servers in place and with looking after them once players arrive. He asks a colleague whether any Claude plugin covers both jobs on Google's cloud, or only one of them.

The colleague points him to the Google Compute Engine plugin on the Claude marketplace, an MCP server (a server that gives Claude tools to call). Its listing states that it "Enables you to agentically manage your cloud compute infrastructure spanning deployment and operations." By the listing's own claim, then, the scope includes both stages Tomás cares about: deploying compute resources and operating them afterward. "Agentically" means the management is carried out through an agent using the server's tools.